Kwame wrote a mod, an extension that hooks into Claude Code, which asks a model to classify each commit message against his team's long convention guide. Every call sends the same guide again, with only the commit message changing.

Prompt caching fits this pattern. Claude Code 2.1.292 (October 6, 2026) added it to `$.model.complete`, the call mods use to get a model completion. From that version, `prompt` and `system` take blocks of text, and `cache: true` on a block caches the request up to that block.

Because the cache covers the request up to the marked block, order matters. Kwame puts the unchanging guide first, for example as a block in `system`, marks that block with `cache: true`, and passes the changing commit message in `prompt`. His teammates need 2.1.292 or later to run the mod this way.